**New to this. A user has a scheduled shortcut in Claude in Chrome. What does it look like in the Compliance API?**

It's a local session, the Compliance API's term for a session that runs on a user's machine. Claude in Chrome's classic side panel and its scheduled shortcuts both fall in this group. You retrieve them from `/v1/compliance/apps/sessions/local`, where `product_surface` is `claude_in_chrome`. Coverage for this product is in beta.

Don't take that label as the whole of a user's Chrome activity. A Claude in Chrome conversation can be a local session, a remote session, or a chat, so some conversations won't be in the local list at all. The session endpoints are available only to Claude Enterprise organizations.